The `configs` array of the `agent_toolset_20260401` toolset adjusts tools one at a time in Claude Managed Agents (beta). An entry gives the tool's `name`, and `"enabled": false` turns that tool off. Beside it, `default_config` holds the toolset's default permission policy. This entry in a CreateAgent `tools` array disables `web_fetch` and uses the `auto` policy:

```json
{
  "type": "agent_toolset_20260401",
  "default_config": { "permission_policy": { "type": "auto" } },
  "configs": [
    { "name": "web_fetch", "enabled": false }
  ]
}
```